The `/claude-api prompt-audit` subcommand looks for three faults in the instructions of a Claude API prompt: being dated, being repeated, and contradicting one another. When it is used for latency work, the edits it suggests get no special standing. Each is described as a proposal and keeps that status until two results exist for the workload in question: the project's eval shows that quality held, and a measurement shows that the wait fell.